**Using AI or an outside API from an Action**

Some one-click Actions in the Claude Agent SDK email-agent demo need AI, for instance to summarize weekly updates, and others need an external API. For AI, a TypeScript handler passes a `prompt`, plus optional `systemPrompt`, `tools` and `maxTokens`, and gets back a `Promise<T>` from `context.callAgent<T>`. For an external API, it passes a URL and optional options and receives a `Response` from `context.fetch`. Here `context` is the handler's `ActionContext` argument.

```typescript
const summary = await context.callAgent<string>({
  prompt: "Summarize these weekly updates: " + params.text,
  maxTokens: 500
});
const response = await context.fetch(params.url);
```